**Design note: multi-turn streaming chat with server-side fallback**

Our chat service streams answers from `claude-sonnet-5-6` on the Claude API. We use server-side fallback, in beta under the header `server-side-fallback-2026-07-01`, so that a refused request is retried on another model within the same response.

**Model support.** Besides `claude-sonnet-5-6`, the feature supports `claude-sonnet-5-5`, `claude-opus-5-6`, `claude-opus-5-5`, `claude-opus-5`, `claude-fable-5-2`, `claude-fable-5-1`, `claude-fable-5`, `claude-mythos-5-2` and `claude-mythos-5-1`.

**Decision: the request builder always retains `fallbacks`.** After a conversation falls back, later requests that still include the field let sticky routing skip the first model. We avoid paying for a try that is likely to be declined, since attempts skipped this way are unbilled, just like attempts that couldn't start. Without the skip, a refusal by the first model before any output would be charged if its category is a billed one, and a refusal partway through would be charged regardless.

**Decision: budget for the handoff in streams.** If the first model writes text and then declines, that text shows up in two places: the first model's output tokens and the fallback model's input tokens. Dashboards should treat this overlap as normal.

**Decision: bound fallback answers.** Each entry in `fallbacks` gets a `max_tokens` value to limit what that model writes. `output_config.effort` is the other per-entry setting available for the same purpose.

**Decision: log the refusal category.** Declined attempts report tokens in `usage.iterations` whether charged or free, so token counts cannot tell us what we paid. For each one we save `trigger.category` from the `fallback` block that follows it.